A person learns by living through events and by checking current information when a question comes up. An AI model in its default setup does neither: it has no lived experience behind it and does no real-time browsing. What remains is the material it encountered while being trained. That body of training exposure is the property named Knowledge in Claude Academy's course on AI Capabilities and Limitations.